**Letting a host app's settings combine with admin policy in Claude Code**

An organization may want the settings sent by an application that launches Claude Code, known as parent settings, to join its admin policy instead of possibly being ignored. Doing so can widen access. Although Claude Code filters what the host sends, the host's sandbox allowlists and permission allow rules take effect when the administrator hasn't also deployed the `allowManaged*Only` locks, such as `allowManagedPermissionRulesOnly`. Certain keys, `availableModels` among them, fall outside those locks. To combine the two, give `parentSettingsBehavior` the value `"merge"` in whichever managed source has the highest priority.